A landscaping franchise on Claude Enterprise keeps a local table of its claude.ai conversations. After removing one through the API, the developer waits for it to reappear in the list with a "deleted" marker so the row can be updated. It never does.

That is how Delete chat in the Claude Compliance API works. Once the call succeeds, the chat stops appearing in list responses and cannot be restored. Its messages are deleted, and so are any files attached to those messages. The row should therefore be updated from the delete response, after checking that `type` is `claude_chat_deleted`.

The marker the developer expected comes from a different path. When a user deletes a chat in claude.ai, the API still lists it, with `deleted_at` populated and an empty `name`. Some related content, such as code artifacts, can outlast a delete.